**Does the region of my Google Cloud Storage bucket affect what I pay for Enterprise Frontier Safeguards?**
*I'd assumed a free feature meant no bill at all.*

Anthropic adds no charge for Enterprise Frontier Safeguards (EFS, in beta), yet your cloud provider still invoices you. Expect charges for what the bucket stores, for reads and writes, for key operations, and for network transfer where it applies.

Location matters for that last item. Anthropic accesses your bucket from its own regions for both reads and writes, and this can change your transfer costs. On Claude Models on Google Cloud (Anthropic managed), the bucket lives in Google Cloud Storage. Decide on its cloud account and a supported region before you begin setup.